**What to expect to adjust on a first cluster run of binder design**

Node selection, storage and the container image are the three things that a site should expect to tune when it first sends binder design steps through a cluster scheduler from Claude Code. The reason is that this path is untested: its authors describe it as written down but not yet run on a customer's cluster. The design loop itself has a longer record, with many runs on single data-centre GPUs under Route A. This caveat comes from the Binder Gauntlet cluster README in anthropics/life-sciences and applies to Route B, the batch-job route.